**Spam controls being considered versus those in use**

Someone expecting AI to detect spam listings of Model Context Protocol (MCP) servers, or expecting community members to have reporting capabilities, is describing ideas that are still being weighed for the MCP Registry, itself in preview. Tighter rate limits have the same status. What the registry relies on at present is verified namespace ownership, validated and length-limited free-form fields, and removal by maintainers. The three candidates for the future are stricter rate limiting, AI-based spam detection and community reporting capabilities.